The Compliance API Activity Feed answers a successful request with a JSON object holding `data`, `has_more`, `first_id`, and `last_id`. The `data` field is an array of `Activity` records. This example has one record, of type `claude_chat_created`, whose `actor` is a `user_actor`:

```json
{
  "data": [
    {
      "id": "activity_01DeFgHjKmNpQrStUvWxYzAb",
      "created_at": "2026-04-10T08:09:10Z",
      "organization_id": "org_01Wv6QeBcDfGhJkLmNpQrSt8",
      "organization_uuid": "abcdef01-2345-6789-abcd-ef0123456789",
      "actor": {
        "type": "user_actor",
        "email_address": "user@example.com",
        "user_id": "user_01TuVwXyZaBcDeFgH2JkLmN4",
        "ip_address": "192.0.2.34",
        "user_agent": "Mozilla/5.0..."
      },
      "type": "claude_chat_created",
      "claude_chat_id": "claude_chat_01CdEfGhJkMnPqRsTuVwXyZa",
      "claude_project_id": "claude_proj_01KGp4eZNug9ri4kE35RSppq"
    }
  ],
  "has_more": true,
  "first_id": "activity_01DeFgHjKmNpQrStUvWxYzAb",
  "last_id": "activity_01DeFgHjKmNpQrStUvWxYzAb"
}
```